Capability negotiation, in which Model Context Protocol (MCP) clients and servers declare the features they support, is unchanged during the deprecation period set by SEP-2577 (created 2026-04-14, Final). That proposal deprecates Roots, Sampling and Logging, yet clients and servers that support these features SHOULD continue to declare the corresponding capabilities. The ones affected are `ClientCapabilities.roots`, `ClientCapabilities.sampling`, `ClientCapabilities.tasks.requests.sampling` and `ServerCapabilities.logging`.